**Q: We're on Legacy ZDR. I figured there'd be an app-only switch that lets our App Attest app use Claude Opus 5.6 while everything else stays as it is. Is that how it works?**

The setting you need applies to a workspace, not just the app. With legacy zero data retention (Legacy ZDR), an App Attest app's Claude API requests to Covered Models, such as Claude Opus 5.6 and Claude Fable 5.2, return a 400 error, since those models require 30-day data retention. Enabling 30-day retention for the app's workspace allows those requests.

Its reach is wider than you expected: Developer API key requests in the same workspace are covered by the setting too. Review what else runs in that workspace before turning it on.